An inventory agent for a warehouse asks to call a stock lookup tool, then refuses before the application returns anything. A second model completes the turn. The saved history now contains a tool call that nobody answered, and the developer is about to strip it out or invent a placeholder result.

Neither step is needed with Resumable Messages, a beta feature of the Claude API (header `resumption-2026-10-08`). The API skips a tool call when it has no result and comes before a `fallback` block in the same `assistant` message. The `fallback` block is the content block that marks the handover to the other model.

The complete stock lookup call stays in `messages` as it was received, like every other complete block. The application leaves it unanswered and doesn't run it, and later requests keep the beta header.